An architecture firm's agent has a tool that renders a building walkthrough, and rendering is slow. The developer wants users to keep talking to the agent during a render, so she opens the tool's definition and hunts for a flag to add or a schema field to change.

There is nothing to edit there. Async tools in Claude Managed Agents, which let a client run a slow custom tool in the background while it keeps messaging the agent, need no change to a custom tool's definition. The tool stays on the agent in its usual form, with `"type": "custom"`, a `name`, a `description` and an `input_schema`. Async tools are turned on at a different step, when the session for that agent is created.

Claude Managed Agents is a beta feature that uses the header `managed-agents-2026-04-01`.